**Q: After editing my system prompt for a round, what do I save so that future me can make sense of it?**

Two things, both in the round's folder `vN/`. Eval hill-climbing, where you iterate on a Claude-powered app against a fixed eval, records each change once as a diff and once as a snapshot. The diff is `vN/change.patch`, and it exists so that the change can be reverted cleanly. The snapshot is the full artifact after the change: your system prompt here, or something like `vN/skill.md` when a skill file is what you are iterating on. With the snapshot in place, you can open any round and read the artifact as it stood, with no need to replay the earlier patches in order.